**Q: Before the initiating-coverage skill assembles a report, what does it check in the company research?**

The input checklist for Task 5 (Report Assembly), in Anthropic's financial-services repository, has four items for the Task 1 company research. First, the research document must exist, at 6,000-8,000 words. Management bios must be complete, meaning 300-400 words each for 3-4 executives. The competitive analysis has to cover 5-10 competitors, and the risk assessment has to cover 8-12 risks. These checks come before any assembly starts, and if one fails the skill says to stop and complete the missing task first.